Availability of event deltas, the feature that previews an agent's response text while the model is generating it, runs through the Managed Agents API. The status is beta, and it applies to all models. Four platforms share that same status:

- Claude API
- Amazon Bedrock
- Claude Platform on AWS
- Claude Models on Google Cloud (Anthropic managed)

Requests need the beta header `managed-agents-2026-04-01`.